**Working with GitLab merge requests across Claude Code 2.1.233 and 2.1.234**

Developers on GitLab gained merge request (MR) support in Claude Code over two consecutive releases. First, 2.1.233 let the `--worktree` flag and the `claude agents` view handle MR URLs, with that view labeling each MR as `!N`. Seeing whether an MR is draft, pending or green came next, in 2.1.234, provided the repo has a GitLab remote and the glab CLI is authenticated. That status display, reading `MR !N` in the footer and statusline, is the GitLab merge request badge.